Imagine a summary table showing that a new configuration of a Claude app costs less than the old one, while nobody has checked whether every case returned usage fields. The number cannot yet be used to make a decision. The developer first moves the eval to a surface that reports usage, if it is not on one already, and then confirms case by case that the fields are there. These confirmations belong to the arm's wiring receipts.